Adding files, in Claude Managed Agents (beta), refers to uploading files and then mounting them in the session's sandbox. Once mounted, the files are there for reading and processing. This is the input side of file handling. The output side is separate: in a session working toward an outcome, a result graded against a rubric, the agent writes its deliverables to `/mnt/session/outputs/` inside the sandbox.